**Q: Never touched App Attest before. Leaving the Console registration aside, what do I change in my Xcode project so the app can call Claude with it?**

Two things. In Xcode, add the **App Attest** capability to your app target under **Signing & Capabilities**. Then pass your client ID to `.appAttest(clientID:)`, which configures App Attest in the Claude for Foundation Models Swift package (in beta, requiring the OS 27 betas).

The client ID comes from your app integration, the record that registers your iOS or macOS app in the Claude Console. It looks like `clid_...`, and you copy it from the integration's **Overview** tab. Create the integration first so that you have an ID to pass.